# Decision guide: switching off the security-guidance plugin in Claude Code

The security-guidance plugin reviews the code Claude writes in three layers: a per-edit pattern check (a string match), an end-of-turn diff review, and a commit and push review. The last two call a model. The right off switch depends on how much you want stopped and how the plugin was enabled.

| What you want | What to set or run |
| :- | :- |
| Stop only the per-edit pattern check | `ENABLE_PATTERN_RULES=0` |
| Stop only the end-of-turn diff review | `ENABLE_STOP_REVIEW=0` |
| Stop only the commit and push review | `ENABLE_COMMIT_REVIEW=0` |
| Stop every model-backed review together | `ENABLE_CODE_SECURITY_REVIEW=0` |
| Stop the whole plugin and leave it installed | `SECURITY_GUIDANCE_DISABLE=1` |

All five are environment variables. Four take the value `0`, and the whole-plugin switch takes `1`.

**Installed in your user scope?** Pause it with this command:

```text
/plugin disable security-guidance@claude-plugins-official
```

Remove it with this one:

```text
/plugin uninstall security-guidance@claude-plugins-official
```

**Enabled by the project's `.claude/settings.json`?** An uninstall from `/plugin` leaves that checked-in file alone and records an override in your `.claude/settings.local.json`. The plugin is then off for you and unchanged for your teammates. If the whole team wants it gone, choose the other option in the same dialog, which uninstalls it for everyone by taking it out of the shared `.claude/settings.json`.

**Enabled through managed settings?** In that case `/plugin` refuses both **Disable plugin** and **Uninstall**.